If a system's architecture sends location data to an analytics vendor, a drafted line reading "we will never share location data" would be a promise the team can't keep, so it should not be written. Some gaps may also call for a wider shift in the policy's position instead of one extra sentence, and those should be flagged. The privacy-legal plugin's policy-monitor skill, in the GitHub repository anthropics/claude-for-legal, lists both points in its quality standards for suggested policy language.